**Reference card: reading and resending thinking blocks in Python**

Code that calls the Claude Messages API with thinking handles a response's blocks in two ways: it reads them and it returns them. A thinking block is the part of `content` that represents Claude's reasoning, separate from the text block with the answer. Both snippets use the Python SDK and Claude Opus 5.6.

**Reading.** Request a summary with `display`, then branch on `block.type`. Use `block.thinking` for a `"thinking"` block and `block.text` for a `"text"` block.

```python
import anthropic

client = anthropic.Anthropic()

response = client.messages.create(
    model="claude-opus-5-6",
    max_tokens=16000,
    thinking={"type": "adaptive", "display": "summarized"},
    messages=[{"role": "user", "content": "Is 391 a prime number?"}],
)

for block in response.content:
    match block.type:
        case "thinking":
            print(block.thinking)
        case "text":
            print(block.text)
```

**Resending.** Append the first response's `content` as the assistant message, add the new user message, and call again with an identical `thinking` value.

```python
messages = [{"role": "user", "content": "Scale a 4-serving recipe with 300 g rice to 7."}]

first = client.messages.create(
    model="claude-opus-5-6",
    max_tokens=16000,
    thinking={"type": "adaptive"},
    messages=messages,
)

messages.append({"role": "assistant", "content": first.content})
messages.append({"role": "user", "content": "And for 10 servings?"})

second = client.messages.create(
    model="claude-opus-5-6",
    max_tokens=16000,
    thinking={"type": "adaptive"},
    messages=messages,
)
```

The two jobs treat blocks differently. Display code may pick the blocks it wants to print. History code passes along everything, because the thinking blocks are how Claude keeps its earlier reasoning. In the second snippet the text of the thinking is hidden by default, so any thinking block is empty, and it still goes back exactly as received. For a request that returns tool results, including the thinking blocks is a requirement.